Anthropic's claude-code devcontainer feature, which installs the Claude Code CLI globally, needs Node.js and npm in the container and accepts three ways of meeting that need. The first is to use a base container image that includes Node.js. The second is to add the Node.js feature to devcontainer.json. The third is to let the claude-code feature attempt to install Node.js automatically, an option described as best-effort.